Everyone on a call should be OK with being transcribed before Claude is brought in, according to Anthropic's advice. That check comes ahead of either route by which Claude enters a video call, which are a person adding it or a person having auto-join switched on. The guidance accompanies Claude Meetings, announced in beta on November 12, 2026.